Kwame maintains the trace collector at an online bookshop. He is setting up routing rules and notices that the address Terraform reports for the Anthropic export has no path on it, so he isn't sure where requests will land.

The value he sees is `endpoint_url` on an item of `anthropic_telemetry_destinations`, the Anthropic Terraform provider's data source for telemetry destinations (endpoints that receive exported traces). It is the base URL of the destination's OTLP/HTTP endpoint, exactly as registered. On delivery, the API appends the per-signal path, such as `/v1/traces`.

One setting overrides this: `traces.endpoint_url`, the full URL that the API posts traces to. When it is set, the path isn't appended. Kwame therefore reads both fields. If `traces.endpoint_url` is `null`, he routes the base URL plus `/v1/traces`; otherwise he routes the full URL.